Updating a CRM (customer relationship management system), sending email, sending Slack messages and assigning tasks are all actions that can be carried out from Claude through a plugin in the Claude Marketplace. These go beyond reading customer data, since they change records or reach other people. The plugin whose listing offers them, alongside its ability to query customer data, is Cora.